Halfway through a home-repair assistant for iOS 27, a developer has two open questions: how to read back the conversation history in Swift, and what the requests arriving at the company's proxy look like. The answers live in different places.

The app uses Claude for Foundation Models, Anthropic's beta Swift package that offers Claude through Apple's Foundation Models framework. `LanguageModelSession`, `@Generable`, `Transcript` and `Tool` are part of Apple's framework, so the history question, which concerns `Transcript`, is answered by Apple's documentation at https://developer.apple.com/documentation/foundationmodels. The same goes for defining a structured type or an on-device tool.

Underneath, the package talks to the Messages API, which the Claude API reference covers. A proxy configured with `.proxied` receives standard Messages API requests, so the second question belongs there. A useful rule is that framework types send the developer to Apple and the underlying API sends the developer to Anthropic.